The form card and the link card are two elements of Claude Code cloud sessions that show requests from a Model Context Protocol (MCP) server. The form card, added in version 2.1.316 (October 31, 2026), lets the user fill in or decline a form the server asks for, instead of the request being canceled without the user seeing it. The link card, added in version 2.1.317 (November 3, 2026), lets the user open or decline a link the server asks them to visit.